**I assumed plugin skills like /design-handoff were fixed, take it or leave it. Ours doesn't match how my team writes specs.**

They aren't fixed. In Claude Cowork, a plugin skill such as /design-handoff from the Design plugin is a starting point. You can customize it with your own practices and expertise, or save the work you've done in a task as a skill of your own. A prompt that offers both routes:

```
Make what we've done in this task so far into a skill, or edit the /design-handoff skill with my feedback.
```

This takes a few minutes of conversation, and from then on the skill runs with your standards.